**The trade-off sentence in the Claude Sonnet 5 review prompt**

The recommended code-review prompt for Claude Sonnet 5 contains a sentence that tells the model which mistake to prefer:

```text
Your goal here is coverage: it is better to surface a finding that later gets filtered out than to silently drop a real bug.
```

Coverage here means reporting every issue found. The sentence weighs two outcomes, an extra finding that is discarded afterward and a real bug that is never mentioned, and declares the first one preferable.